**I'm templating one verification job per subsidiary for the Access Transparency log. Which settings go in the shared block and which must vary?**

The parent-organization key can go in the shared block. It reads the Access Transparency transparency log (beta) of any enrolled child organization through the Compliance API, with `organization_id` choosing the child.

Verification state has to vary. Each child organization has its own log, origin (the string identifying the log), and saved checkpoint, so each one gets its own verification run and its own state. If the jobs use Anthropic's `axt-verify` tool, set a different `--org` and a different `--state` file in each instance of the template. A state file that belongs to another origin is a configuration error, and the tool exits with status `2`.